Working alone over a weekend, a developer at a musical-instrument rental shop produced forty believable customer questions and a tidy scoring guide for the shop's Claude-powered assistant. On Monday the owner sees a score and asks, "Who decided these were the questions that matter?" She declines to base a launch on it.

The missing pieces are the sign-offs. An eval for a Claude-powered application needs two of them from the person who will use it: one on the inputs and one on the grading method. Forty plausible-looking inputs and a sensible-looking rubric (the scoring criteria) that this person never saw produce an eval that nobody trusts, so the sign-offs are the real product. The developer pauses twice: once to show the owner the inputs and confirm that they are the cases she cares about, and once to confirm that the grading measures the right thing.